**Keeping a record of who viewed flagged messages**

An organization on Claude Models on Google Cloud (Anthropic managed) that wants audit entries for calls such as `GET /v1/compliance/review/items/{id}` or `GET /v1/compliance/review/cases` has a setting to change first. Google Cloud sends the Safety Cases API's read routes to a log type that starts disabled: Data Access logs, which must be turned on. Responses to cases follow another path, since the `respond` route goes to Admin Activity audit logs.